**Leaving Claude Sonnet 4.5 while deployed on Microsoft Foundry**

*We got word that Sonnet 4.5 is deprecated. What did Anthropic suggest moving to, and did that model ship on Foundry or would we have to change providers?*

Anthropic named Claude Sonnet 5.5 as the recommended migration target when it announced the deprecation of Claude Sonnet 4.5 on September 30, 2026. Claude Sonnet 5.5 had launched two days earlier, on September 28, 2026, with the model ID `claude-sonnet-5-5`, and Claude in Microsoft Foundry was one of its launch platforms. The other four were the Claude API, Claude in Amazon Bedrock, Claude Platform on AWS, and Claude Models on Google Cloud (Google managed).